**Outside text in `user` messages during async calls**

Outside text in a `user` message includes a message that a Claude API application relays and a log that a user pastes. While an async tool call is running, Claude sometimes treats such text as that call's result. This happens even when the application sends results only in `tool_result` blocks. As with tool output, Claude's reading of this text must not be relied on to hold back a risky step.